Artifact database reads in Claude Code were adjusted in version 2.1.269, released on September 11, 2026. The change concerned reads that save into the session scratchpad. Such reads had been stopping for working-folder approval, and after this release they no longer did. The release stated the change only for reads with the session scratchpad as their destination.